Leila, a product designer, tries a workflow supplied by her design tool's connector in Claude Code and gets `scan of this skill has no result yet`. She wonders whether she broke something.

The workflow is an MCP skill, a skill served through a Model Context Protocol (MCP) server, and the message calls for waiting first. Leila should retry in a minute, then try again after 15 minutes. If the message is still there, the next step is to ask the connector's provider to check for causes such as an unsupported `.zip` archive, since skills that contain a `.zip` archive don't load.

A similar-looking message, `scan stopped this version`, has a shorter remedy: tell the connector's provider. In both cases the person to contact is the provider of the connector that serves the skill.